**Give me the gap list: which Claude models have threshold compaction on Anthropic-hosted Foundry but not on Azure-hosted Foundry?**

Ten models make up the gap:

- Claude Fable 5.2, Claude Fable 5.1 and Claude Fable 5
- Claude Mythos 5.2, Claude Mythos 5.1 and Claude Mythos 5
- Claude Opus 5.6, Claude Opus 4.7 and Claude Opus 4.6
- Claude Sonnet 4.6

All ten are listed for Microsoft Foundry (hosted on Anthropic) and also for Claude Models on Google Cloud (Google managed). None of them is listed for Microsoft Foundry (hosted on Azure). Threshold compaction here means the beta Messages API feature that writes a summary of older context automatically when a conversation reaches the token threshold you configure.